**Since Claude Fable 5.2 has a million-token window, it can write me a million-token answer, right? And can it send back pictures?**

No on both counts. The 1M-token figure is Claude Fable 5.2's context window, and output has its own, smaller ceiling: a synchronous Messages API call to Claude Fable 5.2 returns at most 128K output tokens. If a deliverable needs more text than that, one synchronous response won't hold it.

Images work in one direction only. Claude Fable 5.2 accepts text and images as input, so a diagram or a scanned page can go into the request alongside your instructions. What comes back from Claude Fable 5.2 is always text.